**Q: Our support flow has to run a `lookup_order` tool first. After we moved to Claude Mythos 5.2, pinning it through `tool_choice` fails. What's the supported approach now?**

Set `tool_choice` to `auto` and ask for the tool by name in the prompt, for example "Call `lookup_order` before you answer."

```json
{"tool_choice": {"type": "auto"}}
```

Use `strict: true` if the arguments need to be valid against the tool's schema. Structured outputs are the other supported route.

The failure is expected: `tool_choice` types `any` and `tool` return a 400 on Claude Fable 5.2 and 5.1, Claude Mythos 5.2 and 5.1, Claude Opus 5.6 and 5.5, and Claude Sonnet 5.6 and 5.5.